After a launch, a trainer who prepares salespeople at a logistics company has to guess which topics her course explained poorly. She would like evidence that arrives on its own.

At Asana, that evidence comes from the AI agent that answers product questions posted in a shared Slack channel. Anthropic's September 29, 2026 article on Asana explains that when the same question keeps coming up and the agent keeps posting the same record, the agent creates a task for the enablement team to update the training material and documentation.

The article names two benefits. The process frees the enablement team's time for strategic, higher-priority work. It also informs other areas of the business: many questions on a particular topic around a new product signal that the enablement team should focus there with extra training or information.